**How a Claude button shows focus**

A ring 2 pixels wide in the fill color wraps a focused Claude Platform OAuth (beta) sign-in or Linked billing button, and a 2-pixel line in the text color is drawn 2 pixels out from the button. The colors come from the CSS variables `--claude-button-fill` and `--claude-button-text`, so they follow the light or dark variant. Both effects form the focus outline, applied through `:focus-visible`.

```css
.claude-button:focus-visible {
  outline: 2px solid var(--claude-button-text);
  outline-offset: 2px;
  box-shadow: 0 0 0 2px var(--claude-button-fill);
}
```